From a shell, one cURL command fetches Security posture activities from the Activity Feed of Anthropic's Compliance API. It filters on the type `org_security_control_attestation_updated`, starts at a UTC timestamp, sorts ascending, and passes each parameter through `--data-urlencode`:

```bash
curl --fail-with-body -sS -G \
  "https://api.anthropic.com/v1/compliance/activities" \
  -H "x-api-key: $ANTHROPIC_COMPLIANCE_ACCESS_KEY" \
  -H "anthropic-version: 2026-10-21" \
  --data-urlencode "activity_types[]=org_security_control_attestation_updated" \
  --data-urlencode "created_at.gte=2026-10-20T00:00:00Z" \
  --data-urlencode "order=asc" \
  --data-urlencode "limit=5000"
```

Authentication uses a Compliance Access Key that covers the organization and has the `read:compliance_activities` or `read:org_audit` scope. The header that holds it is `x-api-key`.